**Q: I'm pretty new to security work and our team has a long list of findings. Someone told me the NodeZero plugin for Claude can help us decide what to fix first and then check our fixes. Did I understand that correctly?**

You did. According to its Claude marketplace listing, the Horizon3 NodeZero plugin gives access to exploitability data and proof-of-exploit context so that users can "prioritize what actually matters." Exploitability data concerns whether a weakness can be exploited, and proof-of-exploit context is the supporting evidence that it can. The listing then describes a second step: validating fixes by running verification tests. So the sequence it lays out is to rank findings using exploit information, and afterward test again to confirm that the fixes hold.